Type, the Claude marketplace plugin for the shared team workspace of that name, lists eight tools in addition to its `type_apps_*` group. One is `type_auth_status`. Three are automation tools, and four are channel tools, Channels being one of the ways Type organizes a team's work:

```
type_auth_status
type_automations_history
type_automations_status
type_automations_test
type_channels_archive
type_channels_create
type_channels_list
type_channels_merge
```